**Q: My team's information is scattered across Slack, Gmail, and Google Drive. If we get Claude Enterprise, will everyone have to download things and upload them by hand for Claude to use them?**

No. The Claude Enterprise plan includes connectors for workplace tools, which link Claude to services your team already works in. You can connect Google Drive, Gmail, Google Calendar, GitHub, Microsoft 365, and Slack, so all three tools you named are covered. Once a tool is connected, Claude can search and retrieve context from your existing documents, emails, calendars, and team communications without manual uploads. If some of your colleagues keep code in GitHub or work in Microsoft 365, those can be connected too.